# Worked example: an alert-triage agent on MCP Events webhooks

A team runs an agent that triages incidents through an MCP server implementing the Events extension (SEP-3415, created 2026-10-05, Final; the current specification governs later changes). It has two webhook subscriptions, one for all P1 incidents and one for incidents on the payments service. Both deliver to the same receiver URL.

**A P1 incident opens on payments.** It matches both subscriptions, so two messages arrive. They share an `eventId`, the application-level identifier of the upstream event. Each has its own `webhook-id`, the transport-level identifier of one delivered message. The receiver discards retries by `webhook-id` and therefore accepts both messages. Had the two identifiers been the same, the second subscription's delivery would have vanished silently.

**Five lower-severity alerts follow while the LLM is working.** Processing one event may take seconds to minutes of model time, so they wait. The receiver has no credit or token to withhold, because SEP-3415 has no protocol-level flow control. Inference is the dominant bottleneck, which makes the pipeline consumer-bound.

**The client sorts the backlog.** The client SDK can prioritize by event type, severity or recency, and this team chooses severity.

**One alert is slow to process.** That would cause head-of-line blocking, where a slow event delays the ones after it. The SDK can keep a queue per subscription and let the agent framework process events concurrently or by priority, so the P1 queue does not wait behind the slow payments alert.

**The team asks whether strict ordering is needed.** Triaging alerts is one of the cases, along with reacting to new emails and responding to messages, where eventual consistency with deduplication is sufficient for most agents. They build nothing stronger.